**Usage credits turned on mid-session need a restart**

Turning on usage credits while a Claude Code session is already running does not apply them to that session straight away: they take effect once Claude Code has been restarted. Users have been told this directly since Claude Code 2.1.268, which added the explanation to the message titled "Usage credits required for 1M context".